It is late at a florist-delivery network, the new proxy settings have applied cleanly on Kubernetes, and the support team is asking when their order-assistant app can reconnect. The developer has the app, two in-house workers, and a stopped sandbox manager to bring back.

Self-hosted Claude Managed Agents has a set order after a dispatcher proxy or address change, such as one made for an upgrade from 0.16.0 or earlier. The dispatcher, which manages sandboxes, starts first, once for each environment:

```bash
kubectl -n cma scale deployment cma-dispatcher --replicas=1
```

Only the namespace changes from one environment to the next. Your own workers and your clients start after that, so the app and the two workers wait until the dispatchers have been started.

The command belongs after the settings apply. A dispatcher can delete sessions' files if its proxy or `ANTHROPIC_BASE_URL` changes while it runs.